Authorization server rules are what bound access under workload authorization grants, the beta feature that gets an OAuth access token for each agent in self-hosted Claude Managed Agents. By default, any caller with a role on your server can create agents and vaults, and so choose the scope. A rule that is wider than one agent admits other agents as well.